`senior-digital-skills` is the one skill included in Senior Digital Skills Class, a Claude marketplace plugin made by Lex from SigmaStudioz. The marketplace listing describes the skill as a way to plan, fund, run and measure a hands-on digital-skills class for older adults. Among the topics that its description names are phone basics, QR-code menus, parking and transit apps, wallet passes and tickets, store and restaurant apps, and video calls.